# Questions supervisors ask about the daily-production-report skill

These answers concern the daily-production-report skill in Anthropic's Claude for Manufacturing plugin, which assembles the report for a plant's morning production meeting.

**What does the skill count as its metrics?**
It names three: visibility of OEE (overall equipment effectiveness), supervisor hours, and visibility of downtime and scrap cost.

**Are losses priced only after a breakdown?**
No. Step 5 of the skill prices both downtime and scrap on every run, whether or not a breakdown diagnosis fed into the report.

**Why is scrap sometimes shown in units and not in dollars?**
That happens when no standard cost is available. The skill tells Claude to give scrap in units and to say that it could not be priced.

**What if the plant has no cost rate for downtime?**
Only scrap is priced in that case, and the report states that downtime is unpriced.

**A machine shows availability of more than 100%. Is that an error in the report?**
Not necessarily. Availability is one of the three OEE components, alongside performance and quality, and the skill notes that it can exceed 100% when a machine ran unscheduled overtime. The instruction is "Report it; do not clamp it."

**A large share of stops is coded "Other". Is that treated as data to clean up?**
It is not. When downtime reason codes are inconsistent or heavily "Other", Claude is told to report the coverage problem. The skill regards poor coverage as a finding in its own right and not as a data-cleaning task.